Keys that you put in `OTEL_RESOURCE_ATTRIBUTES` show up as attributes on the metric datapoints and events that Claude Code exports over OpenTelemetry, with no extra setting needed. When you want to keep cardinality (the number of distinct attribute values) under control, you can stop those keys from being attached to datapoints and events. The switch is `OTEL_METRICS_INCLUDE_RESOURCE_ATTRIBUTES`, which starts at `true` and is overridden with `false`.